**The Monday report that never ran**

A supply analyst named Chiara set Claude to compile a stock summary early on Monday, then closed her laptop for the weekend. The summary wasn't there when she arrived. She had also planned to send her manager a link to the result.

Both surprises come from how Claude Desktop on 3P, the desktop app on a third-party provider, handles work. Sessions are local, so the device must be awake to run long processes and scheduled tasks. Chiara needs to keep her computer on and awake while a task runs.

Users also can't share chats or projects with each other, so she shares the output file instead of a link. Claude writes artifacts and scheduled-task results to `~/Claude/` in her home directory.